**What goes inside a batch, structurally? Is there a special prompt format for it?**

There's no separate prompt format. In the Message Batches API, a Message Batch is a list of requests to create a Message, and you pass that list in the `requests` parameter when you create the batch. Every item has two parts: a unique `custom_id` that identifies the request, and a `params` object containing the standard Messages API parameters, such as `model`, `max_tokens` and `messages`.

One item looks like this in JSON:

```json
{
  "custom_id": "ticket-1042",
  "params": {
    "model": "claude-opus-5-6",
    "max_tokens": 1024,
    "messages": [
      {"role": "user", "content": "Summarize: the export button does nothing."}
    ]
  }
}
```

A few Messages API parameters, `stream: true` among them, aren't supported in batches and return a validation error.